**Q: How do I tell when a file on the Claude API is going to expire? Some of mine show a date and others show null.**

Read the `expires_at` field in the metadata returned by List Files (`GET /v1/files`), part of the Claude API's beta Files API. When it holds a value, that is an RFC 3339 datetime string, such as `2025-05-15T18:37:24.100435Z`, marking the moment the file expires and becomes unavailable for download. Null means the file does not expire. For files uploaded with `expires_in_seconds`, the value is the upload time plus that number of seconds, so a file uploaded with `expires_in_seconds` set to 3600 gets an `expires_at` one hour after its upload. The field is optional in the metadata object.